One connection, three internal servers: a developer at an aquarium wonders how a question about feeding schedules finds the feeding server and not the ticket-sales or water-quality one. She had started sketching her own dispatcher.

The MCP tunnel in Claude Enterprise, which connects private Model Context Protocol (MCP) servers to claude.ai, already includes one. It is `mcp-proxy`, the proxy, a container in the tunnel stack that runs inside the aquarium's network.

Claude's request arrives encrypted, and the tunnel client (`tunnel-client`) hands it on still encrypted. Decryption happens at `mcp-proxy`. The proxy looks at the request's hostname and matches it to a route, the named pointer to one server's internal URL. It forwards the request to that MCP server, takes the response, and returns it encrypted through `tunnel-client` to Claude. Her task shrinks to giving the stack one route for each of the three servers.